A postdoc has just registered her single-cell dataset for an scVI model and wants to confirm, before going further, that the counts layer and batch column were recorded as she intended. The scvi-tools skill in Anthropic's Bio-Research plugin (GitHub repository anthropics/knowledge-work-plugins) has a data preparation reference that covers this check. Registration is done by `setup_anndata()`, which registers an AnnData object's data for the model. To view the result for scVI, the reference calls `scvi.model.SCVI.view_anndata_setup(adata)` on the same object:

```python
scvi.model.SCVI.setup_anndata(adata, layer="counts", batch_key="batch")

# For scVI
scvi.model.SCVI.view_anndata_setup(adata)
```

Here `layer="counts"` names the layer holding raw counts, and `batch_key="batch"` names a column in `adata.obs`. The second call is the one that displays the setup.